Tomás, a freelance web developer, returns to a client's storefront project and finds the remote link to his Claude Code session closed, with a complaint about his login. He suspects a typo in a settings file.

His transcript holds one of these Remote Control lines:

```text
Remote Control disconnected — Claude.ai login expired — run /login to restore Remote Control
Remote Control disconnected — Claude.ai login expired — run /login, then /remote-control
Remote Control disconnected — Claude.ai login was rejected — run /login, then /remote-control
```

Both `Claude.ai login expired` and `Claude.ai login was rejected` mean that claude.ai no longer accepts his saved login token, because it expired or was revoked. Claude Code uses that login to renew the connection's credentials, so it stops Remote Control. Tomás runs `/login`, and adds `/remote-control` when the line asks for it. These messages were added in Claude Code v2.1.225.